**Agent Skills: questions and answers**

**What are they?** Anthropic defines Agent Skills as organized folders of instructions, scripts and resources, built around a SKILL.md file, that agents discover and load on demand for specialized work. Its article of January 22, 2026, "Building agents with Agent Skills: Equipping agents for specialized work," explained why it moved from specialized agents to skills.

**Why would a strong reasoner need them?** Anthropic likened agents to a math genius doing taxes from first principles, when most people would prefer an experienced tax professional. Agents reason brilliantly in novel situations, it said, but often miss important context, can't easily absorb an organization's expertise and don't automatically learn from repeated tasks.

**What does a skill folder look like?**

```
brand-style-guidelines/
├── SKILL.md
├── docs.md
├── slide-decks.md
└── apply_template.py
```

**Why does that folder contain a Python file?** Anthropic kept seeing Claude write the same slide-styling script and asked it to save the script as its own tool:

```python
prs = Presentation(sys.argv[1])
for slide in prs.slides:
    ...
```

**Which names are allowed?** The `name` field in the SKILL.md frontmatter accepts lowercase letters, numbers and hyphens only, up to 64 characters. It cannot include XML tags or the reserved words "Anthropic" or "Claude." The name `brand-style-guidelines` meets these rules.

**Do many skills crowd the context window?** Progressive disclosure, or loading content in stages, is meant to prevent that and to make skills composable. At runtime the model is shown only each skill's name and description from the YAML frontmatter. Claude reads the full SKILL.md if it determines the skill is needed, and documentation in `references/` loads only on demand. Anthropic says the three tiers allow an agent to hold hundreds of skills without overwhelming its context window.